A litigation associate has been told to break a cause of action into its elements and chart each one by Friday. She is also tired of checking court records by hand to see whether the other side has filed anything.

Two agents in the `litigation-legal` plugin of Anthropic's Claude for Legal repository apply. The Claim Chart Builder builds an element-by-element claim chart, and it works for either a patent or a civil cause of action:

```
/litigation-legal:claim-chart
```

The Docket Watcher takes over the checking. It is a scheduled agent that monitors court dockets for filings and deadlines, and a docket watcher is also among the repository's managed-agent cookbooks. The chart and the docket results are drafts for attorney review; the plugins include source attribution on every citation to support that review.